A front-end developer prototypes a spreadsheet-formula helper as a single-page web app. The JavaScript in the browser calls the Claude API at `api.anthropic.com` directly, and every request is rejected as a cross-origin request. Her company's organization has a zero data retention (ZDR) arrangement with Anthropic.

The arrangement explains the failure. Organizations with ZDR cannot call the Claude API straight from a browser, because the API rejects their cross-origin (CORS) requests.

The fix is to move the call to a server. The web app sends the user's question to the company's own back end, the back end makes the Claude API request, and it passes the answer back to the page. With that routing, the browser talks only to her server and never makes a cross-origin request to the Claude API.